**A note to a newly appointed Owner: your controls during an MCP tunnel leak**

Welcome to the role. In Claude Enterprise, an Owner or Primary Owner takes the first action when an MCP tunnel credential leaks, so learn where the controls are. Start from **Organization settings > Tunnels** in claude.ai.

**Revoke, on a tunnel's page.** Setup tokens and connect tokens are listed under **Setup tokens** and **Connect tokens**. Find the token by its partial **Token** value and select **Revoke** in its three-dot menu. For a connect token, expect a staggered result. It cannot open new connections once revoked, while the ones already open end within about 5 minutes. If Anthropic's token check is having an outage, they end within 1 hour. Our own clusters or hosts on that token disconnect until they get a new one.

**Rotate, for a Beta token.** Some research preview tunnels show a **Beta token**. Don't look for **Revoke** there, because that token has none. If it could be exposed, rotate it, knowing that the tunnel clients using it will disconnect, and contact our Anthropic account team.

**Manage keys, for the Tunnels API.** This control is on the **Tunnels** page under **Tunnels API**. Suppose a research preview tunnel shows a Beta token or says "Use connect tokens for this tunnel." If a Tunnels API key, a cluster, a host or an Owner's account could be exposed, revoke each active key there. The rule holds even when the suspected exposure is a host or an account and no particular key is known to have leaked. Further steps follow that revoke, depending on what was exposed.